**Cursors by hand or by iterator: a textbook comparison**

Many Claude API list endpoints split their results using two linked names: the response field `next_page` and the query parameter `page`. A program can manage them itself or leave them to a Claude SDK.

*By hand.* The program sends a list request, optionally with `limit` to cap the items per page, and processes the `data` array. It then examines `next_page`. A `null` value means nothing remains. Any other value is sent as `page` on the following request. The value is opaque, so the program copies it unchanged. If the endpoint supports sorting, the program also keeps `order` (`asc` or `desc`) fixed, because a cursor is valid only for the direction it was created with. This approach suits a screen that shows one page at a time.

*By iterator.* A job that wants every item can use SDK auto-pagination, which follows `next_page` on its own and moves forward only. The examples use the beta Sessions API of Claude Managed Agents, with `client` as an SDK client. In two languages the list call is itself iterable: `for session in client.beta.sessions.list()` in Python and `for await (const session of client.beta.sessions.list())` in TypeScript. Five others name a method:

| SDK | Expression |
| --- | --- |
| Ruby | `client.beta.sessions.list.auto_paging_each` |
| PHP | `$client->beta->sessions->list()->pagingEachItem()` |
| C# | `(await client.Beta.Sessions.List()).Paginate()` |
| Java | `client.beta().sessions().list().autoPager()` |
| Go | `client.Beta.Sessions.ListAutoPaging()` |

Each form walks through every session.